Why would a tracing or mocking tool notice other HTTP traffic yet overlook calls made by the Anthropic Python SDK? If the tool patches `httpx`, it is watching the wrong package, since the SDK uses the fork `httpx2`. Affected tools include `respx`, `pytest-httpx`, Sentry's `httpx` integration and OpenTelemetry's `HTTPXClientInstrumentor`. The remedy is to make `import httpx` resolve to `httpx2` by running `httpx2.alias_httpx()` one time, earlier than any `httpx` import. In `pytest`, load that call from your own module with `python -m pytest -p <module>`.

```python
import httpx2

httpx2.alias_httpx()  # must precede every import of httpx
```